At a logistics firm's help desk, Chloe gets a ticket: a dispatcher clicked "Continue with Claude" on an app's site and was asked to log in, though Claude is already open in another tab.

This can happen with Sign in with Claude (beta). A user may be asked to log in before the approval page appears, even when already logged in to Claude. Chloe tells the dispatcher to check that the address is auth.claude.com, then log in with Google or an email address.

Two related messages have simple answers. "Your organization requires single sign-on (SSO)" means the dispatcher must log in through the organization's SSO. "Sign in again to continue" means logging in to Claude again. For help with the Claude login or approval page, the dispatcher contacts Claude support.